Python and TypeScript share a class name, `AnthropicGoogleCloud`, for their beta clients to Claude Models on Google Cloud (Anthropic managed), the Anthropic-operated Claude API behind a Google Cloud project. They differ in packaging. Python gets it from an extra on the main package, `pip install -U "anthropic[google_cloud]"`:

```python
from anthropic import AnthropicGoogleCloud

client = AnthropicGoogleCloud()
```

TypeScript gets it from a dedicated package, `npm install @anthropic-ai/google-cloud-sdk`:

```typescript
import { AnthropicGoogleCloud } from "@anthropic-ai/google-cloud-sdk";

const client = new AnthropicGoogleCloud();
```